Every hostname in a hiking-conditions agent's config is well formed, yet the request to save it still comes back as a 400. The developer had typed "Pacific Time" as the hikers' time zone.

Format is not the only thing Claude Managed Agents validates for `web_search` and `web_fetch`. Provider-dependent rejections happen at the same moment, and there are three to look for:

- a listed domain that Anthropic's crawler may not access
- a `user_location.country` that is unsupported, where the message ends `not a country the search provider supports`
- a `timezone` that is not a valid IANA name

`user_location` is the `web_search` setting for an approximate location, and its `country` is a two-letter uppercase ISO 3166-1 code. The corrected entry in the `configs` of `agent_toolset_20260401` is:

```json
{
  "type": "web_search",
  "name": "web_search",
  "enabled": true,
  "user_location": { "type": "approximate", "country": "US", "timezone": "America/Los_Angeles" }
}
```